**Q: So if I told Anthropic's analytics agent that a dashboard looks stale, or asked it why a pipeline broke, it's meant to send me elsewhere rather than dig in. Correct?**

Correct, going by the warehouse skill skeleton that Anthropic published on June 3, 2026, which outlines the instructions Claude gets for data warehouse questions. The second step of its Quick Start Workflow is titled "Out of scope — escalate, don't guess". It names five kinds of request: access requests, pipeline troubleshooting, stale dashboards, root-cause assertions, and product/pricing recommendations. For any of these, Claude is told to redirect the asker to the owning team and not to answer. Both of your examples fall on that list.